**Claude Code 2.1.345: questions and planned actions**

Claude Code 2.1.345, dated December 10, 2026, changed what happens after Claude asks the user a question. A single reply from Claude can contain a question together with other planned actions. From this version, those other actions no longer ran once the question had been asked. Claude instead decided again what to do, using the answer that the user gave.